# From streamed event to printed text: tracing the `ant` read loop

An event from a Managed Agents session passes through two filters before a shell demo prints it. The first runs inside the Anthropic CLI, `ant`, and the second runs in `jq`. The loop needs `ant` 2.14.1 or later, plus `jq`.

The first filter is a GJSON path given to `--transform` on the beta stream command:

```sh
exec {stream}< <(ant beta:sessions:events stream --session-id "$SID" \
  --transform '{type,text:content.#(type=="text").text,err:error.message}' --format jsonl)
```

Each event leaves this stage as a single JSON line. `type` is copied as it stands, `text` comes from the content entry whose type is `text`, and `err` comes from `error.message`.

After a short pause and the kickoff message, the second filter takes lines from the descriptor one at a time:

```sh
while IFS= read -r -u "$stream" event; do
  case $(jq -r .type <<<"$event") in
    session.status_idle|session.status_terminated) break ;;
    session.error) printf '\n[Error: %s]\n' "$(jq -r '.err // "unknown"' <<<"$event")" ;;
    agent.message) jq -r '.text // empty' <<<"$event" ;;
  esac
done
exec {stream}<&-
```

Consider three lines arriving in turn. The first is a `session.error` without a message, so the `// "unknown"` fallback prints `[Error: unknown]`. That branch has no `break`, because the session may retry, and reading continues. An `agent.message` comes second, and its `text` is written to the terminal. The third is `session.status_idle`, which ends the loop.

The exit branch looks at nothing but the type. It fires on termination or on the first idle status, including an idle status in which the session has not finished and is waiting on the user.